A platform engineer at a food-delivery company is scripting the setup of a new Anthropic organization. One step should start sending traces of Claude requests to the company's monitoring vendor, but the script's call is refused when it uses the Console Admin API key.

That step adds an OpenTelemetry destination, a record that tells the Claude API which OTLP endpoint receives its spans and how to authenticate there. On the Claude API, adding one through the Admin API takes admin credentials. There are two routes: sign in to the CLI as an admin, or use an `org:admin` token for a service account that has the admin role.

The refusal is expected. A Console Admin API key is always refused for changes to destinations, and other API keys are refused by default too. The engineer should run the step from an admin CLI sign-in or give the script the service account's `org:admin` token.